A home-brewing helper diagnoses spoiled batches. Its developer assumes that forcing the answer into fixed fields would also squeeze Claude's reasoning into those fields, so the app sends two requests: one for working out the problem, and another for reformatting the conclusion.

The second request is unnecessary with JSON outputs, the part of Claude's structured outputs that is set through `output_config.format`. On a supported model such as `claude-opus-5-6`, the schema binds only Claude's direct output. Thinking is outside its reach, and so are tool calls and tool results. Claude can reason freely about fermentation temperature, call a tool that fetches the brew log, read whatever the tool returns, and then deliver the diagnosis as JSON that follows the schema.

If malformed tool inputs ever become a problem, the response schema is the wrong place to fix them. Strict tool use (`strict: true` on the tool) covers tool names and inputs.